An operations associate at a wealth management firm has exported an account list that is too untidy to analyze. His team has installed Anthropic's financial-analysis plugin from the anthropics/financial-services repository, and he wonders what to type so that Claude picks up the right instructions.

Ordinary wording is enough. The plugin's clean-data-xls skill is meant for data that is messy, inconsistent or in need of prep before analysis, and its description lists the phrases that trigger it:

- "clean this data"
- "clean up this sheet"
- "normalize this data"
- "fix formatting"
- "dedupe"
- "standardize this column"
- "this data is messy"

If repeated rows are his main worry, he can write "dedupe". When a single column is the trouble, "standardize this column" fits, and for a general tidy he can say "clean up this sheet".